**Q: I've mostly built integrations that check an API every few seconds. How does the Zoom plugin want me to pick up status changes in Contact Center?**

Through events. The partner-built Zoom plugin for Claude, in Anthropic's knowledge-work-plugins repository, sets an event-driven contract for Zoom Contact Center integrations with three rules:

- Do not poll as a primary strategy. Polling is the repeated checking you describe.
- Subscribe early and keep handlers idempotent, meaning that handling the same event twice has the same effect as handling it once.
- Handle out-of-order or repeated events safely.

Early subscription matches the plugin's canonical lifecycle, which registers callbacks before launching the UI and then processes status and context events once the channel view has started.